A developer who wants an AI tool that can understand a codebase, make edits to its files and run commands is describing three capabilities that Anthropic lists for its agentic coding tool. That tool is called Claude Code. It belongs to the category of agentic coding tools, which Anthropic characterizes as able to plan an approach and work through implementation details with less hand-holding than earlier AI coding assistants needed.